**Getting a Claude Code subagent's actions checked on Amazon Bedrock**

Suppose you use Claude Code's auto mode through Amazon Bedrock and want a subagent's actions reviewed before they execute. Whether that happens depends on the model the subagent uses. No check is requested from Amazon Bedrock for subagents on Opus 4.1, Sonnet 4.5, or anything older. To bring such a subagent under the checks, move it to a newer model, for example Sonnet 5, by entering that model's full ID in the subagent's `model` field.